**Q: Changing an MCP server's name only touches the request config, right? The message history shouldn't care.**

A: That holds for new conversations only. If Claude Opus 5.6 rejects an MCP connector server name in a conversation that is already running, updating `mcp_servers` and `tools` isn't enough. The history you send back contains `mcp_tool_use` blocks, and each carries the server's name in `server_name` (`serverName` in Java and PHP, `ServerName` in C# and Go). Put the new name in every one of those blocks that refers to the server.

There is a catch: rewriting those blocks edits earlier turns of the conversation. As a result, you might need to drop the failing blocks.